The service behind a board-game rules checker exports its Anthropic credentials at startup, then opens a shell for the commands Claude requests. The developer wants that shell to start without them. With the Claude API's bash tool (`bash_20250124`) the application launches the shell itself, so it can strip the variables at that moment. Anthropic's Python example removes three: `ANTHROPIC_API_KEY`, `ANTHROPIC_AUTH_TOKEN` and `ANTHROPIC_IDENTITY_TOKEN`.

```python
keys = ["ANTHROPIC_API_KEY", "ANTHROPIC_AUTH_TOKEN", "ANTHROPIC_IDENTITY_TOKEN"]
unset = [arg for key in keys for arg in ("-u", key)]
process = subprocess.Popen(
    ["/usr/bin/env", *unset, "/bin/bash"],
    stdin=subprocess.PIPE,
    stdout=subprocess.PIPE,
    stderr=subprocess.STDOUT,
    start_new_session=True,
    text=True,
)
```

The comprehension puts `-u` before each name, and `/usr/bin/env` unsets those variables as it starts `/bin/bash`. Commands that Claude asks for then run without inheriting the key or either token.